**Must I pick one effort level for everything? My Claude API sweep was inconclusive: some tasks flipped, most didn't.**

That is a mixed curve, and it points to two levers aimed at the tasks that flipped. The first is re-running failures: run everything at a low setting and retry only the failures at a higher one. It needs a usable failure signal (tests, a checker or a validator), and you should price in the checker and the doubled wall-clock time on failures. The second is varying effort between user turns with the per-message form, which keeps the cached prefix where it's accepted. Something must decide which turns are hard, either a known task type or a classifier whose cost and mistakes count. Validate either choice on your eval.